Subsection 8.3.8 of protocols drafted by Anthropic's clinical-trial-protocol skill lists events of special interest for medical devices: malfunctions (any failure of the device to operate as intended), migration or displacement, fracture or breakage, surgical site and device-related infections, need for removal or revision, and thrombosis or embolism related to the device. Every event of special interest is reported to the sponsor within 24 hours. Device malfunctions are reported to both sponsor and manufacturer immediately and may require returning the device for analysis.